A user who has a request but no particular business in mind can get suggestions of businesses to call. For every business suggested, the user receives two things: a phone number and a brief for the call that is ready to use. This feature is part of PlaceCall, the Claude marketplace plugin whose AI caller phones US businesses on the user's behalf.